**I work with survey data, and filters make me nervous. Anthropic threw out the trivial chats before computing its AI Fluency Index, so couldn't that have reshuffled which behaviors came out on top?**

Anthropic checked for that. The February 2026 AI Fluency Index used a screener that dropped greetings, single-word exchanges, test messages, and pure chitchat from its Claude.ai sample. The researchers then manually reviewed 200 of the screened-out chats, and the review indicated that chats of this kind did not qualify for any AI fluency indicator, the 11 observable behaviors the study measured. On that basis, Anthropic is confident that the screener did not influence the relative rankings of the behaviors. Note that the stated confidence concerns relative rankings specifically.